Juno, an AI health assistant for chronic illness, tests its mobile app by connecting Claude Code through the Model Context Protocol (MCP) to mobile simulators that run in the cloud around the clock. When a bug appears, Claude Code reproduces it across devices and applies a fix. It then runs CI/CD checks with a Claude Code review and confirms the fix before it ships, as the Juno case study describes.